Startup failure is the risk when a self-hosted Claude Managed Agents server changes providers in order to stop streaming. Streaming can be turned off only on the `gateway` provider, and that provider doesn't accept some settings. Leave one in place and the server won't start, so they must be removed before the switch. One example of such a setting is `inference.model_fallback`.